A coordinator at a legal aid clinic helps people who cannot afford a lawyer. She has heard that Claude offers tools for legal work, but she assumes they are meant for corporate departments and large firms, and she asks whether any address work like hers.

The gallery of artifacts in Claude for Legal includes a group for this purpose. An artifact here is an interactive tool, for example a tracker or dashboard, for a specific legal task. Anthropic's changelog says the gallery holds nine access-to-justice artifacts, and that nonprofit and public interest organizations built five of those nine. The coordinator can look through that group in the gallery, where each artifact opens with an example, and see how the work comes together before she adds her clinic's own data and connectors.